**Q: Third-party deployment, macOS. After an update, Claude Desktop opens the claude.ai sign-in page instead of using our connection. Why?**

Check whether the connection is set only in a user-level profile. For third-party deployments, Claude Desktop v6.6395.0 (2026-11-17) changed the `.mobileconfig` export in Setup so that it produces a machine profile, also called a computer-level profile. On a Mac that has a machine profile, Claude ignores a user-level profile from that version on. A connection that exists only at user level therefore stops working, and Claude usually opens the claude.ai sign-in page.

The fix is to put the connection in the machine profile. For Macs that haven't reached this state yet, move the connection to the machine profile first.